**Q: A coworker insists that all the Claude Sonnet 5-series models end up at the old Sonnet 4.6 rate once the intro period is over. True?**

Your coworker is remembering a plan that was cancelled. Claude Sonnet 5 launched at $2 input and $10 output per million tokens, announced as introductory pricing through August 31, 2026. That rate is now the standard price, and the increase to $3 / $15 that had been scheduled for September 1, 2026 will not occur.

Claude Sonnet 5.5 and Claude Sonnet 5.6 are listed at the same $2 base input and $10 output.

The $3 / $15 rate belongs to the older models: Claude Sonnet 4.6, plus Claude Sonnet 4.5 and Claude Sonnet 4, which are both retired apart from certain cloud platforms.